**Q: Claude Opus 5 support bot, cost per ticket too high. Which prompt lines do I delete first?**

Search the system prompt for instructions to double-check work or to be exhaustive. Anthropic's support-desk prompt-audit evaluation (44 tickets, deterministic grading, August 2026) tested such patterns one at a time, each added to the same clean prompt. On Claude Opus 5, removing "verify twice" cut the cost per ticket by a third, and removing "be maximally thorough" cut it almost as much. Both patterns are common in prompts written for Claude Opus 4.8 and Claude Sonnet 4.6. These results come from one support-ticket set on Claude Opus 5, so rerun your own tickets after each deletion.